Estimating back-end work for a hiking-trail review site, an architect asks whether logging in with a Claude account is something the server handles once per member or on every visit to the login button.

With Sign in with Claude, which is in beta, the answer is every click. Three parties take part: the member's browser, your back end, and `auth.claude.com`. Each click makes your back end do five steps:

1. Redirect the browser with a code challenge, the hash of a random secret called the code verifier.
2. Check `state` and `iss` on the callback that the browser delivers.
3. Send the code and the code verifier to `auth.claude.com`.
4. Validate the ID token that comes back.
5. Create the account, or link an existing one.

Between Steps 1 and 2, the member signs in to Claude and approves the app at `auth.claude.com`.